`anthropic_beta_agent` is the Terraform provider resource whose `tools` argument holds the toolset of Claude Managed Agents (beta). In HCL, the toolset is keyed by its name, `agent_toolset_20260401`, and each entry in `configs` is keyed by the tool's name. This example turns all built-in tools off through `default_config` and then enables `bash`:

```hcl
tools = [
  {
    agent_toolset_20260401 = {
      default_config = { enabled = false }
      configs = [
        { bash = { enabled = true } },
      ]
    }
  },
]
```